**Download the export before you click "Move now"**

Wanting her own copy of two years of conversations, a journalist named Fiona requests a data export from her personal Claude account. She plans to start the move to her newsroom's organization right away and fetch the file over the weekend.

The order matters. Exporting data is the right way to keep a copy of chats before migrating to a Team or Enterprise organization, but the file has to be downloaded before the move starts. That export's link stops working once the personal account closes, and a closed account can't be opened or exported from again.

Fiona should export, download the file, and only then begin the migration. She should also know what the file lacks: the export doesn't include the original files she uploaded.